**Q: The tool my agent runs contacts domains I can't predict. Am I still forced to list hosts on its environment variable credential in Claude Managed Agents?**

No. The `networking` setting on an `environment_variable` vault credential (beta, header `managed-agents-2026-04-01`) accepts `"type": "unrestricted"` for callers whose domains can't be enumerated in advance. Whenever you do know the hosts, use `"type": "limited"` with an `allowed_hosts` array, which names the hosts the secret may be substituted for:

```python
"networking": {
    "type": "limited",
    "allowed_hosts": ["api.notion.com"],
}
```

Limiting domains is strongly recommended for security, because the key is then never shared with an unauthorized host. This credential type isn't yet supported with self-hosted sandboxes.